**Does Claude Code only compact near the limit?**

*My understanding is that Claude Code compacts in exactly two cases: I run `/compact`, or the context gets close to full. So a conversation I walk away from should stay untouched, right?*

There is one more case. Claude Code can also compact a conversation that you leave idle, and this behavior is called idle compaction. Compaction means the conversation history is replaced by a structured summary. The better-known automatic trigger is approaching the auto-compact window, which is how full the context window gets before the automatic pass runs. Idle compaction comes in addition to that trigger, so returning to a session that sat unused and finding a summary in place of earlier messages can be Claude Code's own doing.